**Where do I set the priority number for permission policies? Some users fall under more than one.**

Priority comes from position on the page. In the Enterprise Admin Console for Claude Desktop 3P, permission policies, which give a group different settings, are ranked in the order shown under **Organization settings > People > Permission policies**. Drag a policy to change its ranking.

The order matters when a user has several policies. Most settings come from the highest-ranked policy that sets them, or else from the organization-wide settings. Some settings follow their own rules: for managed MCP servers, the user gets every server that any of their policies selects.